**Study questions: what happens during a hold of the wait call**

With async tools on the Claude Messages API, the application answers slow calls with a running result and declares the wait tool:

```python
{"type": "wait_20261101", "name": "wait", "max_wait_seconds": MAX_WAIT_SECONDS}
```

A *hold* is the period when the application leaves a `wait` call unanswered. The questions concern the sample Python loop based on the tutorial "Build an async tool loop".

**1. A user types during a hold. What should a loop that accepts new messages do?**
It should stop waiting. The same applies to the other wait, after Claude has ended its turn while a call runs. The unmodified sample sends only one user message, at the start.

**2. Can the typed text be appended to the last entry in `messages`?**
No. `add_results`, the function that adds tool results to `messages`, expects only results in the last message and rebuilds it. Keep the user's text separate, and let `add_results` build each `user` message, placing the text after the results.

**3. New output arrives during a hold. Can the loop decide right then to skip the progress update?**
No. The response isn't stored during a hold, so `last_results`, the results in the last message while no response follows it, still has the earlier results. Decide only after `add_response` has stored the response.

**4. What does skipping an update involve?**
The loop retains that update's output and makes no request.

**5. An error ends the loop during a hold. Is the wait call left unanswered?**
No. A held wait call isn't in `messages` yet, so it needs no answer.